**One call per level seems like plenty for choosing a Claude effort setting. Why would I need more?**

A single call can mislead you, because token use at a given level changes from run to run. Effort sets how many tokens Claude spends on a response, but a level doesn't produce a fixed count. In Anthropic's example on Claude Opus 5.5, three runs of the same prompt used 19–116 thinking tokens at `high` and 77–97 at `medium`. One `high` run thought less than every `medium` run. Had that been your only sample, you would have ranked the two levels from an outlier. Send many prompts at each level, preferably real requests from your app, and compare the averages.